**I'm new to protocol writing and always assumed that once a patient stops taking the study drug, they're out of the trial. Is that how the NIH/FDA template in anthropics/healthcare treats it?**

That assumption is mistaken. The NIH/FDA clinical trial protocol template separates stopping the study intervention from leaving the study. A participant may discontinue the intervention yet remain in the study for follow-up, especially for safety and efficacy endpoints where applicable. Section 7 suggests that authors consider requiring separate documentation for intervention discontinuation and for participant discontinuation/withdrawal. It also says a dedicated Case Report Form (CRF) page should capture the date and the specific underlying reason in either case.